The beta header `anthropic-beta: webhooks-2026-10-07` must be on every request to `GET /v1/organizations/webhooks`, the Claude API call that lists an organization's webhook endpoints. When the header is left off, the response is `404`, exactly as if this API did not exist. The header alone is not sufficient, because requests also return `404` until Anthropic turns organization webhook endpoints on for the organization.

```bash
curl https://api.anthropic.com/v1/organizations/webhooks \
    -H 'anthropic-beta: webhooks-2026-10-07' \
    -H "Authorization: Bearer $ANTHROPIC_API_KEY"
```